The Taktile connector in the Claude marketplace reaches two parts of a Taktile workspace besides decisions: Case Management and Taktile Agents. In Case Management, a user working in Claude can look up cases and update them. Taktile Agents, which the listing describes as part of the logic of automated decisions alongside AI models, can be inspected and updated through the same connector.